**Permanent archiving among the Managed Agents Terraform types**

Most Claude Managed Agents resources are deleted when the Anthropic Terraform provider runs `terraform destroy`, but two are archived for good. The archiving also cascades: retiring an agent archives its deployments, and an archived deployment's schedule is over. The safe order for preserving a schedule is to move the deployment to a new agent and only then destroy the old one. Where a resource has deletion protection turned on, destroy returns an error first. The two types, both calling beta APIs, are `anthropic_beta_agent` and `anthropic_beta_deployment`.